**Q: To see what a Claude Code Review setting used to be, do I have to dig up the earlier Compliance API event and diff them?**

The `claude_code_review_config_updated` activity in `GET /v1/compliance/activities` already carries pre-change values in its `previous_*` fields. They go missing under different conditions:

- `previous_enabled` and `previous_show_tips` are absent when no configuration existed before the update.
- `previous_environment_id`, `previous_model`, `previous_per_review_limit_usd`, `previous_review_level` and `previous_verification_enabled` are absent in that case too, and also when no value had been set.
- `previous_repo_monthly_limit_usd_cents` is absent when no default monthly limit was set.

A missing `previous_model`, for example, can mean either a first-time configuration or an existing one that had no model set.